# Decision Guide: An scvi-tools Run That Will Not Start

When an scvi-tools analysis stops before training begins, the troubleshooting guide in Anthropic's bio-research plugin links each symptom to a specific cause. Work through the branch that matches.

**Does loading or handling the data end in a memory error?** The dataset is too large for system RAM. Choose among three options. For initial exploration, take a random subsample, such as 50,000 cells drawn with `np.random.choice(adata.n_obs, 50000, replace=False)`. To open the file in AnnData's backed mode, use `sc.read_h5ad("large_data.h5ad", backed='r')`. To shrink the matrix, keep only highly variable genes with `adata[:, adata.var['highly_variable']].copy()`.

**Does setup report that `batch_key` or `labels_key` is not found?** The name given does not match any column in `adata.obs`, the table of per-cell annotations. Print `adata.obs.columns.tolist()` and look for columns whose names contain "batch" or "sample".

**Is no GPU detected?** CUDA is either not installed or its version does not match. Gather evidence from both sides. In Python, print `torch.cuda.is_available()`, `torch.__version__` and `torch.version.cuda`. In the shell, run `nvidia-smi` and `nvcc --version` to see the system's CUDA.

If the versions disagree, reinstall PyTorch with the build that matches. A system on CUDA 11.8 uses the `cu118` index:

```bash
pip install torch --index-url https://download.pytorch.org/whl/cu118
```

A system on CUDA 12.1 uses the `cu121` index:

```bash
pip install torch --index-url https://download.pytorch.org/whl/cu121
```